`ant --profile <name>` runs one Anthropic CLI command under the named profile, a saved Claude API login, and leaves the default profile as it was. Setting `ANTHROPIC_PROFILE` inline for the command serves the same one-off purpose.

```sh
ant --profile <name> models list
ANTHROPIC_PROFILE=<name> ant models list
```

An exported `ANTHROPIC_API_KEY` or `ANTHROPIC_AUTH_TOKEN` overrides the selected profile. From `ant` 2.17.0, a profile passed with the `--profile` flag is exempt from that override.